**"Amending or retiring a group" and the charter Changelog**

"Amending or retiring a group" is the Model Context Protocol (MCP) process that later changes to a group charter follow. It applies to the charters of working groups and interest groups, the documents that record a group's mission, scope, leadership, membership and operations. Besides following this process, a later change adds a row to the Changelog in the charter being amended.